Half of a real estate brokerage works in Outlook and Word while the other half uses Google Docs and Sheets, and a developer wants a chart of Claude conversations per app. The Compliance API on Claude Platform returns all of them from the local session endpoints (`/v1/compliance/apps/sessions/local`, Claude Enterprise only), labeled by `product_surface`. Claude for Microsoft 365 add-ins, in desktop or web apps, appear as `office_agents/excel`, `office_agents/powerpoint`, `office_agents/word`, or `office_agents/outlook`. The Google add-ins appear as `office_agents/google_docs`, `office_agents/google_sheets`, or `office_agents/google_slides`, and their coverage is in beta. The chart also needs an "app unknown" bar: a bare `office_agents` value does not say which app produced the session, and it can come from either the Microsoft 365 add-ins or the Google ones.